**My delete handler for the Compliance API treats all 503s alike. A reviewer says the error code changes the meaning. What's the difference?**

Your reviewer is right. For project and file deletes in the new projects experience, read `error.details.error_code` in the 503 body first.

With no error code, the result is unknown: the delete might have run in part or in full. Don't assume the project or file is untouched, and retry the call as you would after a timeout.

Two codes take the response out of ordinary backoff retries (1 second, doubling up to 60 seconds). One is `deletion_not_run` when it arrives with the header `x-should-retry: false`. The other is `organization_data_location_unknown`. Route those two to a separate branch instead of the loop that handles transient Compliance API server errors.